The migration of Claude API calls out of `limited` sandboxes in Claude Managed Agents (beta) has six steps:

1. Find the keys and the code that uses them.
2. Check which organization owns each key.
3. List the calls to move.
4. Move those calls out of the sandbox.
5. Remove each API key that another organization owns from the places searched in step 1.
6. Run the first search again to check the result.

The last step passes when no sandbox code makes a listed call and no other organization's API key is left.